Tomás spent years as a freight dispatcher and is now writing up an agent for the anthropics/agent-sdk-workshop repository that reroutes delayed trucks. His testers keep asking what the sample records represent and why the agent cares about them.

The repository's agent README template has a heading for this, "The scenario". Under it, the author describes what is in the mock data, meaning the made-up records the agent works with, and what situation the agent is handling. The template poses two questions to answer:

- What does a human doing this job have open on their screen?
- What decision are they trying to make?

Tomás writes that a dispatcher has a list of late loads, a driver roster and a weather report open, and is deciding which load to reassign first. Testers can now picture the job before they run the agent.